Yuki joined a fintech team last week. Her first ticket says the reporting app must call the company's internal customer API and read from the shared database, both of which already run on the team's Ankra platform. She is unsure how to attach the app to them and to their credentials.

A slash command in the Ankra plugin for Claude targets this task:

```
/ankra-connect-app
```

The command connects an application to an existing platform service and its secrets. The examples given for such a service are LiteLLM, Harbor, a database and an internal API. Both items on Yuki's ticket appear among them.

The command deals with the service and its secrets together, which answers her question about credentials. It is meant for services that already exist on the platform, as the API and the database on her ticket do.